Leila runs a tool server for her research lab on a remote machine. It speaks streaming HTTP and needs a proper sign-in, and her colleagues want to refer to its resources directly in their prompts. She asks which version of Anthropic's coding tool first handled all that.

The answer is Claude Code 1.0.27, which extended its support for MCP servers, the servers that supply Claude Code with tools and resources. That release made three additions:

- Streamable HTTP MCP servers became supported.
- Remote MCP servers, both SSE and HTTP, gained OAuth support.
- MCP resources could be @-mentioned, that is, referenced in a prompt with `@`.

A related piece followed in version 1.0.35, which added support for MCP OAuth Authorization Server discovery. If Leila's setup depends on that discovery, 1.0.35 is the release that introduced it.